# Annotated Python: deciding what to do with a held checkpoint

Before a custom verifier calls the consistency endpoint of the Access Transparency transparency log (beta, Compliance API), it can compare two tree sizes. One belongs to the signed checkpoint it saved earlier, and the other belongs to the latest published checkpoint.

```python
def next_step(held_size: int, latest_size: int) -> str:
    if held_size == 0:
        return "adopt_latest"          # (1)
    if held_size > latest_size:
        return "verification_failure"  # (2)
    return "request_proof"             # (3)
```

1. Any log extends the empty log, so a size-0 checkpoint requires no proof. Sending `from=0` would only produce `400`.
2. The required integer `from` may not exceed the latest tree size, and the API answers `400` when it does. Here the value came from a checkpoint the log once signed for you. A log unable to prove it extends such a checkpoint has failed verification, so do not file this as a usage mistake.
3. Every size from 1 through the latest size is valid. Equal sizes yield the empty proof.

For a held size of 1180, the third branch sends this request. An optional string parameter, `organization_id`, is also accepted.

```bash
curl --fail-with-body -sS -G \
  "https://api.anthropic.com/v1/compliance/transparency_log/consistency" \
  --data-urlencode "from=1180" \
  -H "x-api-key: $ANTHROPIC_COMPLIANCE_ACCESS_KEY" \
  -H "anthropic-version: 2026-10-21"
```

Three fields come back. `type` is always `transparency_log_consistency_proof`. `hashes` lists the base64 proof hashes in the order RFC 9162 defines. `checkpoint` is the newest signed checkpoint, the one the proof extends to, and it includes the tree size.